**Which fields come back when I read a flagged message?**

I'm designing a table to store messages from our Safety Cases and want the shape before I write the schema.

**Answer:** A message read in the Safety Cases API (beta, part of the Compliance API) gives you an object whose `type` is `compliance_review_item`. Its other top-level fields are:

* `item_id`, `organization_id`, and `workspace_id`
* `created_at` and `content_expires_at`
* `actor`, the recorded sender
* `user_profile_id`
* `read_reason`, such as `{ "type": "safeguards_review" }`
* `details`

The message is nested in `details`. There, `type` is `message`, and the remaining fields are `message_id`, `model`, `content`, and `content_unavailable_reason`. The stored request and response are inside `content`.